**Setting up OpenTelemetry destinations from infrastructure code. Which calls are restricted?**

In a Claude Console organization, the following Admin API requests are sensitive actions, because they affect how the organization is monitored. Send them with an access token that has the `org:admin` scope:

```
POST   /v1/organizations/telemetry_destinations
POST   /v1/organizations/telemetry_destinations/{destination_id}
DELETE /v1/organizations/telemetry_destinations/{destination_id}
POST   /v1/organizations/telemetry_destinations/{destination_id}/workspaces/{workspace_id}
DELETE /v1/organizations/telemetry_destinations/{destination_id}/workspaces/{workspace_id}
POST   /v1/organizations/telemetry_destinations/{destination_id}/test
```

Those lines add, change and delete a destination, add and remove a workspace on it, and test it. Even if an admin allows API keys to perform sensitive actions, a Console Admin API key still can't add, change or delete a destination or change which workspaces it covers.